The bio-research plugin in Anthropic's anthropics/knowledge-work-plugins repository connects Claude to preclinical research tools and databases, covering literature search, genomics analysis and target prioritization. Its stated aim is to accelerate early-stage life sciences R&D. Ten connectors are listed: PubMed, BioRender, bioRxiv, ClinicalTrials.gov, ChEMBL, Synapse, Wiley, Owkin, Open Targets and Benchling.